A university IT developer writes an end-of-term job that deletes Claude's data for old course channels in Slack. On the first run, the delete requests are refused for channels where Claude is still switched on.

The refusal is deliberate. The Claude Tag API, in beta for Claude Enterprise organizations only, usually refuses a channel removal while Claude is on, in order to protect channels in use. The job needs an earlier step: find the channel's ID, which starts with `slch_`, and change the channel's settings so that `enabled` is `false`. In the C# and Go SDKs the setting is spelled `Enabled`. The recommended order is to turn Claude off, check what the channel inherits from places such as its Slack workspace, and then send the removal. One exception is a restricted compliance configuration, such as zero data retention, where removal works even while Claude is on.